A QA tester working alone at one laptop has to check that a newly built shared-browsing support feature works from both ends. For a Zoom Cobrowse SDK integration, the zoom-cobrowse-sdk skill in the partner-built Zoom plugin (anthropics/knowledge-work-plugins) lays out a test that one person can run. She opens two separate browsers, or one incognito window and one normal window, so that one plays the customer and the other the agent. In the customer browser she opens the customer page, clicks "Start Cobrowse Session" and notes the 6-digit PIN that appears. In the agent browser she opens the agent page and enters that PIN. The session then connects, and the agent side shows the customer's page. From there she can try the features in turn: annotations, data masking and remote assist.